**`allowed_domains` must fit within `allowed_hosts`**

In Claude Managed Agents, `allowed_domains` is a list on a web tool (`web_search` or `web_fetch`), and `allowed_hosts` is the environment's host list. With `limited` networking, every `allowed_domains` entry of an enabled web tool has to be within `allowed_hosts`. Otherwise, creating a session fails with a 400 error. A session update that adds such an entry fails in the same way. Two fixes exist: add the host to `allowed_hosts`, or remove the entry from `allowed_domains`.